**How to diagnose vault and credential errors from a limited sandbox**

In Claude Managed Agents (beta, header `managed-agents-2026-04-01`), code inside a `limited` cloud sandbox can be refused when it calls the Claude API to work with vaults and vault credentials. The status code together with the opening words of the message identifies the reason.

1. **Look for a validation refusal.** Status 400 with a message starting `Requests sent from a sandbox with restricted network access are not allowed to validate a credential.` means the code tried to validate an `mcp_oauth` vault credential.

2. **Check whether key ownership is the cause.** A 403 that begins `The organization that sent this request is not allowed from this sandbox.` means the vault or vault credential request failed because another organization owns the API key.

3. **See whether the `auth` field triggered it.** When a 403 opens with `Requests sent from a sandbox with restricted network access are not allowed to set`, a vault credential request was refused for what it put in `auth`. The C# and Go SDKs call that field `Auth`.

4. **Read the status on the endpoint message.** The text `Requests sent from a sandbox with restricted network access are not allowed to use this endpoint.` arrives as a 403 when the request creates or updates a vault or vault credential. The same opening words arrive as a 400 for other restricted calls, namely those that fail with 400 and are neither a fallback credit redemption nor an `mcp_oauth` validation.

5. **Move the call.** All four messages lead to one fix, which is to issue the request from outside the sandbox. A valid key does not prevent these errors.